**Q: I've written action templates for the Claude Agent SDK email-agent demo. How does the agent learn that they exist? Do I paste their names into the prompt by hand?**

The agent learns through its system prompt, but the list isn't meant to be typed by hand. The demo's Actions Specification (v2) has you add an "Action Capabilities" section, which tells the agent that it can create interactive buttons that users click to execute specific operations.

It has three parts. "Available Action Templates" holds the placeholder `{INSERT LIST OF TEMPLATES HERE - dynamically loaded}`. "How to Create Actions" shows the JSON format, an object with an `actions` array. "Guidelines" covers being highly specific, providing rich context, choosing a style, using the correct template, validating parameters and keeping templates user-specific.